Matrix is Hebbia's product for financial analysis over large sets of documents. As described on claude.com in July 2026, Hebbia's meta-prompting takes a request written in plain language and turns it into prompts. Claude then runs each step of the analysis across hundreds of documents. Every answer lands in its own cell on a grid in Matrix, an arrangement that gives users transparency, traceability and steerability over the work.